Enabling async tools in Claude Managed Agents (beta) is done in the request that creates the session. A Java developer adds one line to the session's builder chain. The value is an object built from `BetaManagedAgentsSessionAsyncToolsEnabledParams.builder()` with nothing configured on it, and the method of `SessionCreateParams.builder()` that receives it is `.asyncTools(...)`. An existing agent and an existing environment are still referenced as usual.

```java
var asyncOn = BetaManagedAgentsSessionAsyncToolsEnabledParams.builder().build();

var session = client.beta().sessions().create(SessionCreateParams.builder()
    .agent(agent.id())
    .environmentId(environment.id())
    .asyncTools(asyncOn)
    .title("Async tools session")
    .build());
```